**Claude model selection when latency matters**

Model selection for a latency-sensitive application means picking a Claude model that balances speed against capabilities. According to the evaluation in the Claude Cookbook retrieval augmented generation (RAG) guide, published July 2, 2024, the models should be evaluated for the specific use case, so that the chosen one meets the latency requirements and still keeps the necessary performance. A generated answer in that evaluation named Claude 3 Haiku, Sonnet and Opus as examples.